`content` is the field of a `compaction` block that carries the summary produced by threshold compaction, the beta Claude Messages API feature that summarizes older context once input tokens reach a trigger. A value of `null` there means no summary was written. One known cause involves requests that include `tools`: the model occasionally calls a tool during the internal summarization step instead of writing the summary. In the Python SDK, where `response` is the result of `client.beta.messages.create`, the check looks like this:

```python
compaction_block = next(
    (block for block in response.content if block.type == "compaction"), None
)
no_summary = compaction_block is not None and compaction_block.content is None
```